Exponential backoff is the waiting pattern that the Anthropic Python SDK uses between its automatic retries of a Claude API request: the pause grows from one attempt to the next. The SDK applies it to a specific list of failures:

- connection errors
- HTTP 408
- HTTP 409
- HTTP 429
- any HTTP status of 500 or above

By default the SDK makes 2 retries, a count controlled by the `max_retries` setting.